**How `ActionsManager` validates a template file**

`ActionsManager`, the TypeScript class that manages one-click actions in the email-agent demo of anthropics/claude-agent-sdk-demos (Actions Specification v2), accepts a template file only when its module exports a `config` with an `id` and a `handler` that is a function. Accepted templates are stored under `config.id`. Any other file is skipped with a warning. If the import itself throws, the error is logged and the remaining templates still load.

```typescript
if (module.config?.id && typeof module.handler === "function") {
  this.templates.set(module.config.id, {
    config: module.config,
    handler: module.handler
  });
} else {
  console.warn(`Invalid action template ${filename}: missing config or handler`);
}
```